An IT administrator at a university maintains an inventory of everything that staff AI agents are able to call. A research office has asked to add a plugin for looking through data in Informatica's IDMC, and she needs the exact names of the callable functions for her records.

The plugin is Informatica Data Exploration, an MCP (Model Context Protocol) server in the Claude marketplace that wraps Informatica's CLAIRE data-exploration agent. Its listing names four tools:

```
data_explore
get_skill_execution_updates
master_data_explore
request_upload_url
```

She enters those four identifiers exactly as written, in lowercase with underscores. Two of them end in `_explore` and are easy to confuse, so she records `data_explore` and `master_data_explore` as separate entries. For the purpose field, she notes the server's stated scope: giving AI agents direct access to dataset contents, column-level insights and MDM (master data management) golden-record queries across IDMC.